An HR business partner is skeptical that a tool built by engineers would spread past the engineering floor, and she wants headcount evidence before she plans training for sales and support staff. Anthropic's case study on Block supplies it. At the time of the case study, around 4,000 of Block's 10,000 employees actively used goose, also called codename goose, the open source AI agent Block deploys internally with Claude in Databricks as the default model. Adoption spanned 15 different job profiles. The case study names sales, design, product, customer success and operations among them, and says the list goes beyond those. So roughly four in ten employees were active users, and the user base reached well outside engineering roles.